# Worked example: which model setting applies in a Claude Tag Slack channel?

An administrator wants to know the `model` setting for a Slack channel set up for Claude Tag. She uses the beta Claude API endpoint Get Slack Channel, with the channel's `slch_` identifier in `$ID` and her API key sent as a Bearer token.

Her first call has no query string:

```bash
curl https://api.anthropic.com/v1/organizations/claude_tag/slack_channels/$ID \
    -H 'anthropic-version: 2026-10-21' \
    -H 'anthropic-beta: experimental-claude-tag-2026-10-21' \
    -H "Authorization: Bearer $ANTHROPIC_API_KEY"
```

Suppose `settings.model` comes back null. Without `include_inherited`, the response lists only what the channel stores, so the null says that the channel sets no model of its own and inherits one.

To see the value in force, she adds the optional boolean query parameter:

```bash
curl "https://api.anthropic.com/v1/organizations/claude_tag/slack_channels/$ID?include_inherited=true" \
    -H 'anthropic-version: 2026-10-21' \
    -H 'anthropic-beta: experimental-claude-tag-2026-10-21' \
    -H "Authorization: Bearer $ANTHROPIC_API_KEY"
```

Now `settings` reflects the channel after the settings levels above it have been taken into account, and every member of `sources` names the level that supplied a value. She reads `settings.model` for the value and `sources.model` for its origin. Had one of the levels been unreadable, this second call would have returned HTTP 503 instead of a resolved result.

For the remaining settings, such as `reply_mode`, she again consults `sources`. A non-null value in the second response does not show that the channel set it, and the source is what separates a channel's own value from an inherited one.